**Label blocks that reach people outside a Claude organization**

Someone who isn't a member of a company's Claude organization can still be subject to the Microsoft Purview sensitivity labels that the company has blocked. What matters is whether the person uses Claude's Microsoft 365 connector with an account from the company's Microsoft tenant: if so, the blocked labels apply. Anthropic described this tenant-wide reach on November 18, 2026 in announcing sensitivity label blocking, a best-effort public beta for Claude Enterprise plans.